**Should the filter name have a dot or brackets?**

A fintech startup's engineer already filters Claude Compliance API lists by date and now adds a call to the Safety Cases API. Before reusing his filter code, he needs to know how names are spelled in each place.

| Kind of parameter | Form | Example |
| --- | --- | --- |
| Range filter | Dot notation | `created_at.gte` |
| Array filter | `[]` suffix | `activity_types[]` |
| Pagination | Depends on the endpoint | `after_id`, `before_id`, or `page` |
| Range filter, Safety Cases API | Brackets | `updated_at[gte]` |

The Safety Cases API is the exception to dot notation, so his existing range code needs a bracket variant for it. Spelling matters because the Compliance API answers a parameter that the endpoint does not define with a 400 `invalid_request_error`. Each endpoint's Compliance API reference page lists its exact parameter names.